**Two different batch failures during our linked billing test**

*QA ran Message Batches with Claude Platform's linked billing beta two ways. One run created the batch but its items failed, and the other run was refused outright. Same root cause?*

They are related, but they are separate rules, and each has its own fix. A request inside a batch that bills a customer comes back as an `errored` result of type `invalid_request_error`. Send that request billed to you instead. The outright refusal, a `403 permission_error`, is what you get for using a customer's access token on Message Batches, an endpoint that doesn't take it. Authenticate as your operator service account, the service account that operates your OAuth app. One exception applies: an organization that Anthropic has limited to billing customers can't use Message Batches at all.